Veterinary staff at a clinic chain wait too long for the visit notes that a Claude API app writes for them, and the developer has no clear place to begin. The `/claude-api latency-optimize` subcommand exists to shorten that kind of wait. Run bare, it reads the code that calls the API and any timing logs, then describes two or three fitting changes without making them.

Text typed after the subcommand becomes the request:

```
/claude-api latency-optimize make it faster
/claude-api latency-optimize try caching and a smaller model
/claude-api latency-optimize is fast mode worth it for us?
/claude-api latency-optimize just list the levers
/claude-api latency-optimize p90 under 10 s
```

It also accepts an unattended search with a named budget. A request for changes permits uncommitted edits to the working tree, while a question or a request for links changes nothing. Billed runs need a yes or a named budget, and committing needs its own yes.